A lookup table of remedies worked in a climbing gym's unit tests but matched nothing in production. The tests for the route-setting plugin's uploader used underscore strings, while live responses held hyphenated ones.

The uploader's Plugins API requests send the `ce-plugins-2026-09-01` beta. A request with that beta gets the `reason` values of an `errored` content scan with hyphens in place of underscores, so `scan_invalid_archive` arrives as `scan-invalid-archive`. The values `scan_did_not_finish` and `scan_unavailable` change the same way.

The developer can normalize the value before the lookup. In Python:

```python
reason = content_scan["reason"]
if content_scan["status"] == "errored" and reason is not None:
    reason = reason.replace("-", "_")
```

The `None` check is needed because an `errored` scan has a `null` `reason` when a compliance configuration prevented it.